**When an older gateway version won't boot**

A failed boot after returning to an earlier version can come from config keys that the earlier binary predates. The way to avoid this with Claude apps gateway, the gateway that Claude Code connects through, is to strip out keys introduced by later releases before starting the rollback. Two keys need special handling. On a policy, `code` gets changed back to `cli` and is not simply removed. On an upstream, deleting `groups` and nothing else gives all developers access to that upstream.